**Every week a few agents lose hours re-routing vague tickets that our old model got wrong. Honestly, is that just how automation goes, or could Claude help?**

What you describe is a known weakness of traditional ML systems. They often struggle with outliers and ambiguous inputs, frequently misclassifying them or defaulting to a catch-all category, and a person then has to step in.

Claude's natural language processing lets it better interpret context and nuance in support tickets. That can potentially reduce the number of misrouted or unclassified tickets that require manual intervention. Note the word "potentially": this is a possible reduction and not a guarantee. A sensible check is to test Claude on a sample of your historical tickets, including the vague ones that your agents had to re-route.